**What the orchestrator-workers pattern solves**

Orchestrator-workers, a workflow from the Claude Cookbook in which a central LLM delegates subtasks to worker LLMs, addresses a specific difficulty: a task needs several perspectives, but nobody can say beforehand which ones will be most valuable. The traditional options both fall short. Prompting by hand means repeating the effort several times, and hardcoded parallelization produces an identical set of variations whatever the context happens to be.